Jonah maintains an open-source date library in a public GitHub repository. He asked Claude Code to turn his edits into a pull request and found them still uncommitted afterward.

That is how `/ship` treats public repositories. The command, which opens a pull request and has Claude review it, doesn't commit your changes when the repository is public. In a terminal, it pushes the commits on a branch other than the default branch and opens a pull request if none is open.

So Jonah commits the change himself, on a branch other than the default branch, then types `/ship` at the Claude Code prompt (v2.1.333 or later for GitHub). The push and the pull request follow from there.

In the VS Code extension and the Desktop app, `/ship` skips its own commit and push in a public repository.